**Searching for `chat font` in VS Code's settings**

`chat font` is the search term that finds the settings for changing the font of the Claude Code chat panel in VS Code. Enter it in VS Code's settings search. The font settings involved are `chat.fontSize`, `chat.fontFamily`, `chat.editor.fontSize`, and `chat.editor.fontFamily`. Their effect is not limited to the Claude Code extension, because the chat font settings also style VS Code's built-in chat.